Tonight's deployment adds a new way to log in to a comic-book collection catalog, but only a few invited accounts are allowed to link so far. Collectors use the same login page all day.

When the OAuth app's **Settings** tab in the Claude Console shows **Who can link** as **Test users only**, sign-up from your connector (Signing in with Claude, beta) needs three preparations ahead of the deploy. The developer adds the email address of the test Claude account to the **Test users** list. He displays the Claude sign-in button to test users alone, for example by checking a cookie. He also confirms that the login page recognizes the browser he tests with as a tester's.

Skipping the second step has a visible cost: everyone who visits the login page would see a button that fails for them.